An email address is the most reliable way to find someone's Contact record in Common Room, using the filter `memberEmail` `eq` the full address. A name with a company works through two filters together, `fullName` `like` the name and `companyWebsite` `eq` the company's domain. A bare name relies on `fullName` `like` the name, and if several people match, Claude should present a brief list and ask the user to pick one. These are the lookup rules in the first step of the Common Room plugin's contact-research skill, which runs each query with `commonroom_list_objects`.